An on-call engineer wants to see which notifications her company's MCP server can publish. She runs `mcpdo @my-server events/list` and gets `events_unsupported`.

The `events/*` commands of `mcpdo`, the experimental MCP Inspector connection client, depend on the MCP Events extension (`io.modelcontextprotocol/events`). That extension exists only for the 2026-07-28 protocol and later, so the connection has to be modern:

```bash
mcpdo connect my-server --era modern
mcpdo @my-server events/list
```

Setting `protocolEra: "modern"` on the catalog entry has the same effect. Two situations produce `events_unsupported`: a legacy connection, and a server that does not advertise the extension. In both, every `events/*` command fails without sending anything to the server. If the error remains on a modern connection, the server is not advertising Events.